**My `sk-ant-...` key or something else? Authenticating `ant` to a server I run myself**

*Self-hosted Claude Managed Agents is running under Docker Compose on my laptop. I was about to export my normal Claude API key for the `ant` CLI. Is that right?*

No. For `ant`, the variable `ANTHROPIC_API_KEY` must hold the server API key, which `.env` stores as `CMA_SERVER__API_KEY`. The Claude API key is what the server itself uses for model calls. Open a second terminal in the release's `compose` directory, where `.env` lives, and run:

```bash
export ANTHROPIC_BASE_URL=http://127.0.0.1:8400
export ANTHROPIC_API_KEY=$(grep '^CMA_SERVER__API_KEY=' .env | cut -d= -f2)
```

The first line aims `ant` at your local server, and the second reads the server key out of `.env`. Reserve that terminal for `ant` and run `docker compose` in the other one. The Compose stack is for development, not production.